Day-by-day token counts for each model are the usual first read in Claude API cost work. The range should begin and end at midnight UTC, set through `starting_at` and `ending_at`. Daily buckets come from `time_bucket_width=1d`, the per-model split from `group_by[]=model`, and the row limit is set with `limit=1000`. All of these go to the usage endpoint of the Usage and Cost Analytics API:

```
GET /v1/organizations/analytics/usage?group_by[]=model&time_bucket_width=1d&limit=1000&starting_at=...&ending_at=...
```